In the file-based way of federating Idira Secure Workload Access (SWA) to the Claude API, spiffe-helper sits between the SWA Agent and the Anthropic SDK. It fetches a JWT-SVID (the short-lived token carrying a SPIFFE ID) from the agent, saves it to a file, and swaps in a new one ahead of expiry. The SDK reads that file. Restrict read access to your workload alone, since any process able to read the file can call the Claude API as that workload. A token provider, which fetches the JWT-SVID in your code, is the alternative.